**Q: Which skills in the Zoom plugin for Claude does an RTMS project need?**

Two of them, according to the Real-Time Media Streams use case in the Zoom plugin, which lives in Anthropic's knowledge-work-plugins repository. The primary one is **zoom-rtms**, which holds the comprehensive documentation for Zoom RTMS (Realtime Media Streams), the WebSocket-based access to live meeting media. The second is **webhooks**, and its job is receiving the RTMS start and stop events. The pairing matches how a session begins: the app gets the `meeting.rtms_started` webhook first and opens its WebSocket connections afterward.